An analytics script at a ski-resort operator pulls session transcripts through Anthropic's Compliance API and assumes that each one disappears 6 years after creation. The developer wrote that rule once and applied it to every transcript.

It fits only some of them. Local session transcripts come from sessions on users' machines, in apps such as Claude Code and Cowork. For these, 6 years is the default storage period. If the organization has set a finite custom conversation retention period in claude.ai (on the Data and privacy page under Organization settings), that period replaces the default. Remote session transcripts come from Claude Tag and from Cowork in the cloud, and they have no default retention period.

The script should branch on where the session ran. Cowork can fall on either side, so the app name alone does not decide it.